**`schedule` and `initial_events` on a Managed Agents deployment**

`schedule` and `initial_events` are the two values passed to `deployments.create()` when a Claude Managed Agents job has a scheduled shape. The resulting object is a deployment. Every time its schedule fires, a session (one run of the agent) is created autonomously. Because the deployment handles this, the per-session kickoff that a developer would otherwise send, `user.define_outcome` or `user.message`, is skipped entirely.